**CMEK trials on Claude Enterprise need their own organization**

CMEK (customer-managed encryption keys) has an organization-wide effect when added on Claude Enterprise. Some features are switched off or behave differently for all users, and the addition can't be rolled back. Adding a key to your main organization is therefore a commitment rather than an experiment. To see CMEK in action beforehand, set it up in a separate organization. Knowing which features turn off or change is also a prerequisite for the setup.